Imagine pointing a working Messages API integration at another Claude model, one that has no programmatic tool calling support, while keeping `web_search_20260209` with its defaults. That version and later ones call search from code execution unless told otherwise, so the API answers with a 400 error naming the setting to add. In Python, the corrected declaration is:

```python
tools=[{"type": "web_search_20260209", "name": "web_search", "allowed_callers": ["direct"]}]
```

For such models, `allowed_callers: ["direct"]` is required on these web search tool versions.